Relative paths such as `build/index.js` and bare command names such as `node` resolve as expected when a stdio Model Context Protocol (MCP) server is launched through the experimental `mcpdo` client, even though the background daemon `mcpdod` holds the connection. The daemon's own working directory and command resolution are not applied to the server. Both are taken from the shell that ran `mcpdo connect`.